**Side by side: your workers on the hosted service and on a self-hosted Claude Managed Agents server**

Teams that already operate workers for Anthropic's hosted Managed Agents service do not have to replace them. A worker runs a session's tool calls, and the same workers can serve a self-hosted server once several parts are adjusted.

| Part | What a self-hosted server requires |
| --- | --- |
| Polling process: connection | The three `export` values printed by the `cma-server-admin` CLI: `ANTHROPIC_BASE_URL`, `ANTHROPIC_ENVIRONMENT_ID`, `ANTHROPIC_ENVIRONMENT_KEY` |
| Polling process: shell | Started with `histchars`, `HISTFILE`, and `INPUTRC` set |
| Session containers | The production changes described below |
| Session images | Each one checked against the custom sandbox image requirements |

**The production shape.** Outside a local experiment, every session gets its own container, typically launched by a spawn script, with `ant beta:worker run` inside. Relative to the standard self-hosted sandbox setup, the container differs in three ways. It does not receive the environment key. It receives the work item's secret instead, stored in a file. Its `ANTHROPIC_BASE_URL` points to an address it can actually reach.

The environment key therefore ends up with the process that polls for work and stops there, while each container carries a credential good for one session.

**If the workers are written with the SDK.** Two further points come into play:

1. *The SDK version decides how tool calls are gated.* Rebuild on the latest version. Its worker pauses for approval when a tool call needs it and refuses to run a call that a policy denies. Built on an earlier version, a worker runs all tool calls immediately on arrival.
2. *Sample code needs edits.* Anthropic's samples for an SDK worker inside the sandbox read the environment key. A worker derived from them won't function unchanged in a session container that holds only the work item's secret.